**How do I describe my tool's parameters to Claude from PHP, and what should the function give back?**

Write the `input_schema` by hand as a PHP array, and return a string. For the Anthropic PHP SDK's beta tool runner, the array has `'type' => 'object'`, a `'properties'` map and a `'required'` list. Every property has a `type` and may add a `description` or an `enum`.

```php
$getWeather = new BetaRunnableTool(
    definition: [
        'name' => 'get_weather',
        'description' => 'Get the current weather in a given location.',
        'input_schema' => [
            'type' => 'object',
            'properties' => [
                'location' => ['type' => 'string', 'description' => 'The city and state'],
                'unit' => ['type' => 'string', 'enum' => ['celsius', 'fahrenheit']],
            ],
            'required' => ['location'],
        ],
    ],
    run: fn (array $input): string => json_encode([
        'temperature' => '20°C',
        'condition' => 'Sunny',
    ]),
);
```

Since `run` is typed `fn (array $input): string`, structured data goes through `json_encode([...])` and a number gets a `(string)` cast.